**A conversation about what a beta header does and does not change for MCP tunnels**

Two engineers are studying MCP tunnels on Claude Platform, the research preview feature that connects a workspace to private Model Context Protocol (MCP) servers.

**Ines:** My Python call to the Messages API passes `betas=["mcp-client-2025-11-20"]`. The date is older than the others I've seen. Is it still good for a tunneled server?

**Tomas:** It is. That value satisfies the required-header rule for MCP tunnels on the Messages API, just as `mcp-client-2026-09-15` and `mcp-client-2026-11-21` do.

**Ines:** What is the header doing for me?

**Tomas:** On the Claude API, a beta header opens up experimental features and new model capabilities that haven't yet become part of the standard API. Yours is the beta for the MCP connector, which is how the Messages API talks to remote MCP servers.

**Ines:** So it's about access. How are tunnels classified for data handling?

**Tomas:** That's recorded separately. For zero data retention, or ZDR, MCP tunnels are not eligible, and the detail given next to that status is "Research preview."

**Ines:** And HIPAA?

**Tomas:** Not eligible either. The applicable endpoint is `/v1/tunnels`. Any application that has to be HIPAA eligible can't lean on MCP tunnels for that.

**Ines:** Where would I learn who sees the traffic?

**Tomas:** The MCP tunnels on Claude Platform page covers the data-flow boundary and subprocessors under Security model. Cloudflare provides the outbound transport and is a subprocessor for this research preview. It gets connection metadata such as timing and byte-volume, but it can't read MCP request or response payloads.

**Ines:** Anything else tied to the preview label?

**Tomas:** Tunnels are provided as-is. There's no uptime, support or continuity commitment, and Anthropic may modify or discontinue them at any time.